**"Before sending, never after"**

"Before sending, never after" is the sizing rule for Claude API conversations on models with preserved thinking, such as Claude Fable 5.2 and Claude Haiku 5.5, where changing an already-sent turn invalidates later `thinking` blocks. Tool results, documents and images are truncated, downscaled or token-counted at ingestion, ahead of the first request that carries them. From then on the client leaves them alone. Reductions needed later go through server-side context editing (tool-result clearing, thinking clearing) or server-side compaction, neither of which counts as an edit.